`POST /rest/api/content/{id}/child/attachment` is the v1 Confluence Cloud endpoint that uploads an attachment. The confluence-api skill in Anthropic's claude-tag-plugins repository specifies a `multipart/form-data` request with a `file` field and two optional fields, `comment` and `minorEdit`. The header `X-Atlassian-Token: nocheck` is required. When the uploaded file has the same filename as an existing attachment, Confluence creates a new version of that attachment.

```
POST /rest/api/content/{id}/child/attachment
Content-Type: multipart/form-data
X-Atlassian-Token: nocheck
```